Immutable infrastructure with attestation is the Advanced tier for configuration integrity in Anthropic's guide "Zero Trust for AI agents", the highest of its three tiers. The implementation has three parts. Agents are deployed as immutable images, the integrity of an image is verified through attestation before execution, and running agents are replaced rather than modified.